**Stripping, applied to individual assistant messages**

Stripping takes the thinking blocks (Claude's reasoning) out of earlier assistant messages once a new user text message is sent. It is the Claude API default on Claude Haiku 4.5 and, on platforms that still serve them, Claude Sonnet 4.5, Claude Opus 4.1, Claude Opus 4 and Claude Sonnet 4. The effect on two typical messages:

```text
Sent:      [thinking 1] [tool_use]
Processed: [tool_use]

Sent:      [thinking 2] [text]
Processed: [text]
```

Here `tool_use` is Claude's tool call and `text` is its written answer. Each message keeps that content and loses only its reasoning.